**Briefing: AI agents in regulated sectors**

This briefing summarizes the position of Anthropic's guide "Zero Trust for AI Agents" on deployments in regulated industries.

**The obligation.** Healthcare, finance, government and other regulated sectors face specific requirements. The guide states that agentic AI deployments must address those requirements too.

**The technical background.** According to the guide, existing security models were not designed for the capabilities that agentic AI introduces. Traditional software follows predefined logic, while an agentic system runs multi-step operations with varying degrees of autonomy. One of the differences it lists is context persistence, meaning memory that an agent maintains across sessions. Retaining earlier interactions, learned preferences and knowledge makes an assistant more capable, but the guide says it creates new data protection needs as well.

**How Zero Trust relates to regulation.** Anthropic's view is that Zero Trust aligns with and enhances existing regulations.

**What has already happened.** The governments of the United States, the United Kingdom and Australia have published Zero Trust guidance. The guide reports that the US requires all federal agencies to adopt Zero Trust by 2027.

**What is forecast.** The guide expects that the governing bodies overseeing these compliance regulations will likely adopt Zero Trust and integrate it into existing requirements. This point is a prediction, in contrast to the published government guidance and the 2027 US federal requirement, which the guide presents as already in place.